**Q: Can protected health information go in a Claude Platform user profile, say in `metadata`?**

No. The user profiles API isn't a HIPAA-eligible service, so protected health information (PHI) must stay out of user profiles. The rule covers the user profile as a whole, which includes `name`, `metadata` and the fields in `external_user_details`.

A user profile's job is to let Anthropic tell one end customer's API traffic apart from the rest, and it can do that with very little in it. Every field is optional apart from `access_type` set to `passthrough` for a customer who buys API access from you.